`title` is the human-readable session title in Update Session, the beta Claude Managed Agents endpoint on Amazon Bedrock (`POST /anthropic/v1/sessions/{session_id}`). It is an optional string with a minimum length of 1 and a maximum length of 500 characters. Sending null does not erase the title; it leaves the title unchanged.

```json
{"title": "Claim 2291"}
```